Ingrid's cluster has a naming convention, so her sandbox resources for Claude Managed Agents (CMA) carry team prefixes. To save a step she also considers letting the pods use the namespace's built-in service account.

`cma-dispatcher`, the program that assigns CMA sessions to sandbox pods, expects specific names unless its flags say otherwise:

- `-sandbox-template` names the SandboxTemplate that the direct path builds Sandboxes from, and defaults to `cma-sandbox`.
- `-warm-pool` names the SandboxWarmPool that claims check out from, and defaults to `cma-sandbox`.
- `-sandbox-service-account` names the ServiceAccount of the sandbox pods, and defaults to `cma-sandbox`.
- `-token-audience` is the audience of the pods' projected tokens, and defaults to `cma-dispatcher`.
- `-namespace` is the namespace of the sandboxes, taken from the service-account mount by default.

Her shortcut will not work, because the service account `default` is refused.